Real-time access to a plant system is available without writing a connector in two cases, which differ in who keeps it running. When the vendor hosts or ships the MCP server, the vendor maintains it and only setup is needed, though whatever limits the vendor's scope has carry over unchanged. When the server comes from the community or a third party, evaluating and wiring it is cheap, but it has no maintainer short of a fork, so a breakage becomes the adopter's problem. Claude for Manufacturing, Anthropic's plugin, ranks these as Tier 1 and Tier 2 of its seven-tier access ladder.